Signature verification code on an AI security server for Inference hooks (Claude Enterprise) has to cope with one transition. Each request is signed with exactly one secret, old or new, and there is no grace period of dual signing to lean on. A few requests signed with the former secret may still show up shortly after the change. This is how signing secret rotation behaves, the immediate cutover triggered by **Rotate secret** under **Request signing**.